A head of marketing at a regional bank finds that her team handles day-to-day campaign checks well but never steps back to ask larger questions. She wants fixed points in the calendar for that. The performance-report skill in Anthropic's Marketing plugin includes a continuous optimization cadence, a recurring schedule of marketing reviews, with two longer intervals. Monthly, it recommends a full performance review that identifies new optimization opportunities and updates forecasts. Quarterly, it recommends a strategic review of channel mix, budget allocation and targeting strategy. These sit above the skill's daily, weekly and bi-weekly tasks. In her calendar, forecast updates go in the monthly meeting, and the question of which channels get how much money goes in the quarterly one.